**I've already cut our Claude API reports down to the content we need, and they still take too long to generate. What's left?**

Once the output is shorter, the next step is to generate it faster, and there are two routes. Fast mode speeds up output and costs more. The other route is a different model, which has its own caveats: a faster model isn't automatically a faster task, and moving to one is a migration. If you suspect that your current model is larger than the reports need, sweep model and effort together on your eval instead of varying the model alone. With either route, time the current setup beside the change in the same run, and confirm that report quality held.